**Pointing the C# MCP client at a server**

Which Model Context Protocol (MCP) server the C# example client uses is decided at launch, by one path on the command line. That path may name a Python script, a Node script or a .NET project file. Someone continuing from the server quickstart's weather tutorial would supply something like `path/to/QuickstartWeatherServer`. In every case the path follows the `--` separator of `dotnet run`.

```bash
# Weather server from the server quickstart
dotnet run -- path/to/QuickstartWeatherServer

# Python, Node and .NET servers
dotnet run -- path/to/server.py
dotnet run -- path/to/server.js
dotnet run -- path/to/server.csproj
```